`source: { type: "url", url: "..." }` is the shape that identifies an image by its web address in a Claude API request written with the TypeScript SDK. It sits inside a content block whose `type` is `"image"`, in the `content` array of a user message. A text block follows it with the instruction for Claude.

```typescript
const response = await client.messages.create({
  model: "claude-opus-5-6",
  max_tokens: 16000,
  messages: [
    {
      role: "user",
      content: [
        {
          type: "image",
          source: { type: "url", url: "https://example.com/image.png" },
        },
        { type: "text", text: "Describe this image" },
      ],
    },
  ],
});
```